Rosa, a technical writer, plans a Claude Code plugin with one skill for house style and one agent that reviews drafts. She wants to prepare her answers before the design conversation starts.

Phase 3, Detailed Design & Clarifying Questions, of the plugin-dev command `/plugin-dev:create-plugin` lists what needs settling. For a skill, a unit of specialized knowledge or a user-initiated action, the points are what triggers it, what knowledge it provides, and how detailed it is. If users invoke the skill themselves, she must also decide its arguments, its tools, and whether it is interactive or automated.

For an agent, which performs autonomous tasks, the points are when it triggers (proactively or reactively), which tools it needs, such as Read, Write or Bash, and its output format. Rosa can decide now whether her reviewer runs after certain actions or only when explicitly requested.